The manager of a school-bus routing assistant on Opus 5.5 approves a few days to stop the app from invalidating its own reasoning, and asks what will be handed over at the end.

`/claude-api preserved-thinking-migration` defines that. The workflow addresses preserved thinking, the Opus 5.5+ check under which a replayed `thinking` block is valid only if the earlier conversation matches its `signature`. It begins by settling scope, quality bar and baseline. Its steps are executed in order, and reporting is part of the execution: it presents a break profile, the ranked causes and the measured result of each fix.

The workflow finishes with two deliverables, the break profile and the changes. The manager can expect an account of how the routing assistant's conversations break, together with the modifications made to the harness, each with its measured result.